**Annotated session: what a Claude Code run leaves in its Compliance API transcript**

A developer, signed in to Claude Code with a Claude Enterprise account on a laptop, works on a layout bug. The Compliance API's local session endpoints, which cover sessions on users' machines, later return the transcript. Each step maps to it as follows.

1. **The developer describes the bug.** The prompt comes back as a `text` block.
2. **The developer attaches a screenshot.** A placeholder `text` block, for example `[image content not shown]`, stands in its place with `truncated` set to `true`. PDFs and other binary or structured blocks get the same treatment. A remote (cloud) session's transcript would omit the block. Neither kind returns raw file bytes.
3. **The client sends skill content as message content.** It appears, but nothing separates it from other user text. Remote transcripts also include skill content.
4. **Claude thinks through the problem.** Thinking blocks are excluded from local and remote transcripts.
5. **Claude reads a 40,000-byte stylesheet through a tool.** The file name is visible in the tool-call input or output, and the file's text is in the result. By default, each `text` entry in a `tool_result` and each `tool_use` input is cut to 10,000 bytes; up to about 1 MiB each is available on request. Remote transcripts have the same limits.
6. **Claude generates an artifact.** Its content sits inside a tool-call input.
7. **Claude replies.** Only the text output is included.

The result documents the requests made to Claude and what Claude returned. It is not a record of what occurred on the laptop.